A restaurant group's wine-pairing agent runs on `claude-opus-5-6` through the Claude API with adaptive thinking. The sommelier who tests it wants to try one version that reasons less for by-the-glass questions and another that reasons more for tasting menus. The developer's instinct is to judge each version by reading the printed reasoning.

Effort is the setting to adjust to change how much Claude thinks. Its effect is read from token counts, because summarized thinking text doesn't show what the thinking cost. Run the questions, record each turn's totals, change effort, run them again and compare. In Python, each request adds to counters that start at zero for the turn:

```python
output += response.usage.output_tokens
if details := response.usage.output_tokens_details:
    thinking += details.thinking_tokens
```

A turn with tool calls covers several requests, so the comparison uses the turn's sums. Thinking is part of the output total.